The `cold-start-interview` skill of Anthropic's claude-for-legal law-student plugin reads `~/.claude/plugins/config/claude-for-legal/law-student/CLAUDE.md` and handles four states:

- If the file does not exist, the interview starts.
- If it contains `<!-- SETUP PAUSED AT: -->`, the skill greets the student and offers to resume from the paused point.
- If it has `[PLACEHOLDER]` markers but no pause comment, the skill offers to start fresh or resume where the placeholders begin.
- If it is populated, with no placeholders and no pause comment, the skill skips the interview unless `--redo` is given.